**Q: Full list of block types for `lesson.json` in `k12-lesson-plan-creation`, please. Also the callout kinds.**

The schema for `lesson.json`, the file from which this skill makes every lesson document, defines these block types: `from_shared`, `paragraph`, `labeled`, `callout`, `h2` or `h3`, `list`, `phase_header`, `cards`, `table` or `data_table`, `fill_table`, `number_line`, `source_card`, `answer_box`, `page_break`, `group` and `columns`. A `callout` takes one of four kinds, which are `special`, `student-task`, `teacher-note` and `student-note`. Its shape in the schema is:

```
{type: callout, kind: special|student-task|teacher-note|student-note, label, text}
```